**Where a confirmed flaw should be sent**

Mirela tests software for a living. While reading through the code behind a set of lesson-planning tools for teachers, she found a security weakness, reproduced it, and now wants to tell the right people.

The code she read is the GitHub repository anthropics/k12-teacher-skills, which holds the agent skills included with Claude for Teachers and is maintained by Anthropic. Its security policy, the file SECURITY.md, names the channel. Anthropic's security program is managed on HackerOne, and the policy asks that any validated vulnerability in the project's functionality be reported through the HackerOne submission form:

```
https://hackerone.com/4f1f16ba-10d3-4d09-9ecc-c721aad90f24/embedded_submissions/new
```

The request covers validated vulnerabilities, which fits Mirela's case because she has confirmed the problem. She opens that form and files her report there.